A supervisor at a car-rental desk approves an upgrade from a tablet, but the same question stays open on the clerk's screen until someone dismisses it by hand.

The TypeScript reference custom tool loop for Claude Managed Agents (`@anthropic-ai/sdk` 1.19.0 or later, beta namespace) answers calls side by side and cancels work that has become unnecessary. Every step, either confirming or running a call, is a task keyed by step name and call ID, with its own `AbortController`. After each streamed event the loop recomputes the needed steps and aborts the rest:

```typescript
for (const [key, task] of tasks) {
  if (!steps.has(key)) task.abort();
}
```

`steps` holds the steps needed now, and `tasks` holds the controllers already started. Once the tablet's approval is processed, the clerk's confirm step is no longer needed and its signal fires. The developer's `callTool` and `approvedByUser` functions receive that `AbortSignal` and should stop when it aborts, which is what closes the dialog.